Reading 1,000 tokens from the cache uses only 100 tokens of an organization's Priority Tier input capacity on the Claude API. Writing 1,000 tokens to the cache uses 1,250 when the cache lifetime (TTL) is 5 minutes and 2,000 when it is 1 hour. Ordinary input or output tokens draw capacity one for one, leaving aside the separate rate for US-only inference. These multipliers (0.1, 1.25, 2.00 and 1) mirror relative token pricing and are called burndown rates. They concern organizations with an existing Priority Tier commitment, a legacy offering no longer sold.